**Claude Desktop v5.11492.0 and repeated sign-in requests**

Version v5.11492.0 is the Claude Desktop release to compare against when the Code tab asks you to sign in too often. The check applies if, for local, WSL, or SSH sessions, you're asked again within three weeks with the same account and organization on the same computer. Look up your Claude Desktop version and update if it is older than v5.11492.0. If the requests continue on v5.11492.0 or later, contact support.